A household budgeting assistant on Claude Sonnet 5.5 sends `thinking: {"type": "between_tools"}`, which skips up-front thinking. Two new features misbehave. Raising effort for one hard question mid-chat fails with a 400 error, and a tool-free feature that ranks debts by payoff order makes mistakes.

Both features call for adaptive thinking, under which the model can think before it answers.

The error arises because effort, the control for how much the model thinks, can't change mid-conversation under `between_tools`. A per-message `output_config.effort` that differs from the level in effect returns a 400 error. Per-message effort is in beta and needs adaptive thinking.

The ranking mistakes have a separate cause. In a request without tools, Claude Sonnet 5.5 under `between_tools` answers without thinking first, and accuracy is lower on tasks that need a few steps of working out.